**Q: I'm brand new to this and I learn best from real examples. How much material actually comes with the Plugin Developer Toolkit? Is there anything for checking my work too?**

According to its claude.com marketplace listing, the Plugin Developer Toolkit (`plugin-dev`) for building Claude Code plugins includes 12+ working examples, so there are at least a dozen to study. For checking your work, it has 6 validation scripts, which the listing describes as production-ready. The written material comes to approximately 21,000 words of documentation. These come along with the toolkit's 7 specialized skills on topics such as hooks, MCP servers, slash commands and agents.